Request-building code often attaches a beta header for one special call and drops it afterward. That pattern is wrong once a refused Claude turn has fallen back to another model on the Claude API. The requests that follow the handover still need the header that the refused request had, so it belongs on those later requests as well. The feature is Resumable Messages, currently in beta, and the header value to keep sending is `resumption-2026-10-08`.